`server-side-fallback-2026-06-01` is one of two beta header values that turn on server-side fallback, the Claude Messages API feature in which the API itself retries a refused request on another model. The other accepted value is `server-side-fallback-2026-07-01`. A beta header is how a request opts in to experimental features and new model capabilities before they join the standard API. Because server-side fallback is in beta, the header has to accompany each request that uses it.